Claude Models on Google Cloud (Anthropic managed) works with customer-managed encryption keys (CMEK), the feature in which Anthropic encrypts certain data at rest using a key the customer controls. On this product the key is a Google Cloud KMS key, so the Google Cloud KMS setup page applies. Whoever performs the setup must hold the Claude Admin role, whose identifier is `roles/claude.admin`.